Nothing completes, whatever the length of the reply, and the self-hosted Claude Managed Agents server has streaming on. After the gateway's address and credential have been checked, one remaining explanation is that the model gateway turns away streamed calls, which fails every turn in that mode. Try to get the gateway to allow streamed calls. If that proves impossible, and only then, turn streaming off on the server.